An import line ending in `/v2` tells you something about a Go program's Claude API traffic. When the program pulls in the Anthropic Go SDK from `github.com/anthropics/anthropic-sdk-go/v2`, it is on the module path introduced with version 2.0.0. No earlier release of the SDK used the API version that 2.0.0 adopted, and that API version is `2026-10-21`.

```go
import "github.com/anthropics/anthropic-sdk-go/v2"
```